Separating one message's output from the next in a Go terminal program takes a newline at the right moment. With the beta streaming tool runner in Claude's Go SDK, that moment is the `anthropic.BetaRawMessageStopEvent` case. The switch below goes inside `for event, err := range events`, itself nested in `for events, err := range runner.AllStreaming(ctx)`, with `err` checked at both levels.

```go
switch eventVariant := event.AsAny().(type) {
case anthropic.BetaRawContentBlockDeltaEvent:
	switch deltaVariant := eventVariant.Delta.AsAny().(type) {
	case anthropic.BetaTextDelta:
		fmt.Print(deltaVariant.Text)
	case anthropic.BetaInputJSONDelta:
		fmt.Print(deltaVariant.PartialJSON)
	}
case anthropic.BetaRawMessageStopEvent:
	fmt.Println()
}
```